The Claude that turns a written generative art philosophy into p5.js code needs room for interpretive implementation choices, so the philosophy should be specific in algorithmic direction yet concise. "Leave creative space" is the label for that rule. It sits beside two others, "Avoid redundancy" (each algorithmic aspect appears once unless a repeat adds new depth) and "Emphasize craftsmanship REPEATEDLY". Together they are the three critical guidelines of the algorithmic-art skill in Anthropic's anthropics/skills repository.